**`claude remote-control`: starting over after sessions end offline**

Running `claude remote-control` again starts a fresh Remote Control environment. This is the recovery step after Claude Code reports that sessions "ended while this machine was offline", because the server has cleaned up the old environment and its sessions can't be resumed. Also read the output below that message. When Claude Code lists kept worktrees there, collect any uncommitted work from them.

```bash
claude remote-control
```